"Restored" and "rebuilt" name the two events that refresh environment variables for an existing Claude Code cloud session in an Anthropic-hosted environment. A VM is restored when you send a message after it paused while idle. It is rebuilt when you reopen the session after the paused VM was reclaimed. Until one of these happens, the session keeps the values it last read, even if you edited, added, or removed a variable. For an immediate change, start a new session or ask Claude to set the value on the command itself:

```text
LOG_LEVEL=trace npm test
```